A graduate student writing about fairness in automated hiring wants an example of a vendor that weighed an AI developer's values alongside its technology. Anthropic's case study on Fountain, a frontline workforce management platform, offers one. After listing the technical qualities that impressed Fountain's team, the study says alignment on responsible AI deployment was equally important in Fountain's choice of Claude. Salim Jernite, Fountain's Chief Product Officer, put it this way: "Anthropic's values around alignment and trust also closely match our own—to provide human-centered AI, with built-in safeguards to protect against discriminatory hiring practices and ensure compliance." The student can quote this as Jernite's statement of Fountain's aim and of why Anthropic suited it.